**Letting users add a marketplace outside Code in Claude Desktop on 3P**

For users to add a plugin marketplace outside **Code**, on a device running Claude's virtual machine for tasks or Chat's advanced file analysis, the sandbox of that virtual machine must reach the right hosts, because Claude Desktop on third-party (3P) downloads there. These are the marketplace's host (`github.com`, for example) and others that serve plugin files or npm packages. Opening a widely shared host like `registry.npmjs.org` carries a risk: Claude's web fetch and shell commands gain access too, and a command can send data to an outside account. The administrator lists these hosts in `allowedEgressHosts`.